A production analyst at a gear manufacturer needs years of job history from an old system running on a server in the building. A colleague offers a login straight into the live database.

The Claude for Manufacturing plugin's access ladder handles this at Tier 4, a read-only database view or replica. It is often the only path for on-prem legacy systems, and sometimes better than the API because it exposes history the API doesn't.

The colleague's login is declined. Work runs against a read-only view or a replica, never the live production database directly, and never without the customer's DBA (database administrator) signing off. The reason given is that a badly scoped query against a production ERP database "is a plant outage, not a bug." The DBA creates the view and grants read access, and schema-wide access is not requested.